**Q: Our app has three Claude features: an explainer for technical topics, a bulk document pipeline that runs all day, and a quick yes/no tagger. We hardcoded one model for everything. Should they differ?**

They can, and your three features line up with the three Claude API model tiers. The explainer belongs on Opus, `claude-opus-5-6`, which is the default choice for most tasks. The all-day pipeline is a high-volume production workload, which is where Sonnet, `claude-sonnet-5-6`, is suggested. The tagger suits Haiku, `claude-haiku-5-5`, provided it stays simple and speed is what matters, since Haiku is meant only for simple, speed-critical tasks.

Per 1M input/output tokens, those models cost $4.00/$20.00, $2.00/$10.00 and $0.10/$0.50. When a new feature doesn't clearly fit the Sonnet or Haiku description, start it on `claude-opus-5-6`.